Last month Ingrid connected a gateway to Claude Tag and watched the console probe it. Now she is connecting her company's OAuth 2.0 token endpoint, and she assumes the console will test that too and warn her if her verification logic is too loose.

It won't, and two terms explain why. The **connection check** is the probe the Claude Tag console runs when a gateway is connected. It doesn't run for token endpoints, so an authorization server connection gets no such probe. The **subject check** is her own server's job: it examines every identity token Claude presents and confirms that the token belongs to her organization.

The subject check is required because every organization's tokens come from the same issuer. At minimum, Ingrid's server rejects any token whose `sub` claim doesn't start with `wimse://identity.anthropic.com/org/<your organization ID>/agent/`.